**Gates on the way to a working EFS workspace**

Setting up Enterprise Frontier Safeguards (EFS), in beta on Claude Platform, resembles passing a series of gates. Each has a visible signal in the Claude Console or in your bucket, and a defined move when the signal is missing.

| Gate | Signal that it is open | If it stays shut |
| --- | --- | --- |
| Bucket added | Your bucket was added on the Data retention page with **Organization** selected | Follow the steps for Amazon S3 or Google Cloud Storage; each provider has its own |
| Bucket usable | **Test setup** passed | Workspaces can't use the bucket yet |
| Card selectable | No **Ineligible** badge on **Enterprise Frontier Safeguards** | The badge's tooltip explains why and what to do |
| Workspace created | The Workspaces page accepts EFS and your storage | Check **Test setup** first, then contact your Anthropic account team |
| Selection in effect | A new object under `slab/` or `safeguards-data/slab/`, plus 10 minutes | Send only test requests with no sensitive data |

An encryption key is not on the list. You may add your own in the same organization-level view as the bucket, but a workspace without one uses an Anthropic-managed key. The bucket has no such fallback: the Console can't create an EFS workspace with nothing under **Sealed Safety Data storage**.

The last gate protects Sealed Safety Data, the encrypted prompts, responses, and model reasoning. Before the bucket selection takes effect, that data might land in Anthropic-managed storage, even for a new workspace. The single exception is an existing workspace on **Legacy ZDR** (Legacy Zero Data Retention) that is getting its first bucket. When another workspace already writes to the bucket, new objects are no evidence, so ask your account team before sending real traffic.